One shared helper function writes Claude's guidance text in a film studio's admin console. Sending three spaces wipes the text for a Slack channel, but the same input returns an error for a reusable setup.

The console is touching two separate things in the Claude Tag API, which is in beta and restricted to Claude Enterprise organizations. A Slack channel or workspace has its own instructions, and a Bundle has its own, and the two accept different values. Text with no visible character clears a channel's or workspace's instructions. For a Bundle's instructions, non-empty text with no visible character returns `400`, and an empty string is the way to clear them.

The separation applies to reads too. A Bundle's instructions never appear in a channel's or workspace's settings, even when reading what applies in a channel. The Bundle object is what holds them.